The developer of a beer-brewing calculator, which scales recipes and explains the arithmetic, once found the right depth of reasoning for Claude Opus 5.5 by trial and error. She assumes the same setting will behave identically after an upgrade to Claude Opus 5.6, and plans to skip retesting.

The control in question is effort. Claude Opus 5.6 offers the same five effort levels as Claude Opus 5.5, so her value is still accepted. A given level, however, doesn't correspond to the same amount of thinking on the two models, and the API raises no error to signal the difference.

Her earlier tuning therefore doesn't transfer automatically. The recommended procedure is to start at `medium`, the default on both models, and then test several levels on the application's own tasks. For her, that means running real recipe conversions at each level and comparing the results.